# One domain, several ways to deliver the setting

Kwame manages a mixed fleet. All of his company's development machines sit under `dev.example.com`, and he wants engineers to have Claude work on those machines from their own computers.

SSH remote sessions in Claude Desktop on third-party (3P), version 1.40609.0 or later, run the Claude Code engine on a host reached over SSH, and the `sshHostAllowlist` key turns them on. On Linux devices, Kwame adds the key alongside his other settings in Claude Desktop's configuration file, `/etc/claude-desktop/managed-settings.json`:

```json
{
  "sshHostAllowlist": ["*.dev.example.com"]
}
```

The form changes with the delivery method. In a `.mobileconfig` or a registry policy, he writes the array as a JSON string. In a bootstrap response, the key sits inside the `codeSurface` object. He lists only this trusted domain, because enabling the feature sends the inference credential to those hosts unless it is one that stays on the device.